**Q: Can sheer data size kill a session for good when we upgrade self-hosted Claude Managed Agents from 0.16.0?**

It can, in two ways.

The first is event history. A session with hundreds of megabytes of events can end permanently. For scale, 10,000 turns take about 140 MB. Raise `limits.max_event_read_bytes` beyond the session's size and add server memory.

The second involves agents that use MCP servers, and it shows up after a rollback. A stored result larger than the old 100 KiB limit can then end its session permanently. Setting `mcp.max_result_bytes` to `102400` preserves that limit. Remove it once you're sure that you'll stay on 0.20.0 and your servers have enough memory for results of up to 8 MiB.